**Q: First time configuring retention. The Console calls the default workspace's retention organization-managed, so is 30-day retention unavailable to us altogether?**

No, that message is about the default workspace. When the Claude Console says its retention is managed at the organization level, turn on 30-day retention for a different workspace.

For an organization with Legacy ZDR (legacy zero data retention), open `platform.claude.com/data-controls/retention` and pick the other workspace from the dropdown menu. Select **Standard data retention**, which some organizations see as **Anthropic managed**, then click **Save** and accept the terms in the dialog box. The setting covers that workspace's requests to every model. If your Business Associate Agreement covers protected health information (PHI) only when you use ZDR, don't send PHI through that workspace.